**Finding out who hit the error**

On Monday, a support lead at an engineering firm notices a failed Claude request against a budget workbook. She wants to contact whoever ran it and help. The firm runs Claude in Excel through its own gateway, and the record names nobody. Her workaround so far has been messaging the whole finance channel.

Office agents export traces to a custom OpenTelemetry collector. On direct provider deployments (Amazon Bedrock, Google Vertex AI or a gateway), the spans, which are records of individual operations, carry no user identity. Attribution comes from a join with data the firm already holds:

1. Open the turn's root span, `agent.query`.
2. Read `session.id`, an opaque session identifier, and `document.url`, the URL of the open Office document.
3. Join those values against the identity provider's session logs.

Claude.ai Enterprise (OAuth) organizations don't need this join, because their spans include `user.email` and `user.account_uuid`.